An online retailer runs two workloads. Catalog enrichment calls Claude Sonnet 4.5 through Google Cloud at a region-specific address. A busy shopping assistant runs on Claude Sonnet 5.5 through the Claude API. The infrastructure lead needs a rollout plan for Claude Sonnet 5.6.

The steps differ by starting model. For code coming from Claude Sonnet 4.6, Claude Sonnet 4.5, Claude Sonnet 4, or Claude Haiku 4.5, replace regional endpoints if you call the model through Claude Models on Google Cloud (Google managed). That covers the catalog job. The same four starting models carry a capacity step: if you have a Priority Tier commitment, plan capacity without Priority Tier.

The shopping assistant has a different step. When migrating from Claude Sonnet 5.5, move heavy traffic gradually on the Claude API. The lead schedules that workload to shift in stages instead of all at once.